Voice calls, text conversations and web sessions are the three channels whose customer interaction data can be brought straight into Claude, together with operational context, so that interactions can be analyzed, trends identified and operational risks uncovered. The connector described as doing this in the Claude marketplace is InfiniteWatch MCP, which carries that data from InfiniteWatch into Claude.